# Code review: a `wag` credential with values outside the field limits

The change under review adds a workload authorization grant (WAG) credential for Claude Managed Agents with the `ant` CLI. WAG is a beta feature that lets an agent reach an MCP server under its own identity.

```bash
ant beta:vaults:credentials create \
  --vault-id vlt_011CZkZDLs7fYzm1hXNPeRjv \
  --display-name Tickets \
  --auth '{type: wag, mcp_server_url: "https://svc:pw@mcp.example.com.:8443/mcp", scope: "tickets:read", aud_tenant: "acme prod"}'
```

**URL.** Three rules for `mcp_server_url` are broken. It embeds a username and password, the hostname ends in a dot, and port 8443 isn't the default. The hostname must also be public and ASCII, the URL must stay within 2,047 characters, and it can't point to an MCP tunnel.

**Tenant.** The value `acme prod` contains a space. The `aud_tenant` field, which names your account on the authorization server, takes printable ASCII without spaces, to a maximum of 256 characters.

**Scope.** `tickets:read` is fine in length. The ceiling is 512 characters and 16 values, and scopes reserved by Anthropic are excluded.

The corrected command:

```bash
ant beta:vaults:credentials create \
  --vault-id vlt_011CZkZDLs7fYzm1hXNPeRjv \
  --display-name Tickets \
  --auth '{type: wag, mcp_server_url: "https://mcp.example.com/mcp", scope: "tickets:read", aud_tenant: "acme-prod"}'
```

**Check these values before merging.** Nothing inside `auth` can be edited later, although `display_name` and `metadata` can. A wrong value means noting the current settings, archiving or deleting the credential, and creating another. Take the notes first, as archiving leaves `scope`, `aud_tenant` and `issuer` without values.

**Add a session test.** Creating the credential never contacts the server, and the OAuth credential validation endpoint doesn't support `wag` credentials, so run a session that references the vault.